A developer at a weather-alert service wants the background worker that calls Claude to have an identity of its own. Her Python script tries to create one and is rejected, though the same admin key lists members without trouble.

What she is creating is a service account, and the Admin API call in SDK releases from August 26, 2026 on is:

```python
sa = client.beta.organization.service_accounts.create(name="inference-worker", organization_role="developer")
```

The rejection comes from the credential. Service account endpoints, along with the workload identity federation (WIF) endpoints for issuers and rules, refuse API keys and require an `org:admin` OAuth token. The default client reads that token from `ANTHROPIC_AUTH_TOKEN` and sends it as `authorization: Bearer`. When both `ANTHROPIC_AUTH_TOKEN` and `ANTHROPIC_API_KEY` are set, the SDK uses the API key, so she should unset `ANTHROPIC_API_KEY` for this script.